**When Claude fills a complicated form with the PDF Viewer plugin, I assume it starts by getting a list of the fields. Is that how it works?**

Yes. In the AI-assisted approach of Anthropic's `/pdf-viewer:fill-form` command, the first step is a call to `display_pdf` without the elicit option (`elicit_form_inputs`), so the user is not prompted for values up front. Claude then inspects the `formFields` that come back. For each field, `formFields` gives its name, its type, the page it appears on, and its bounding box, which is the field's location on the page. In the command's W-9 example, the returned names are cryptic ones such as `f1_1`, `f1_2`, `f1_3` and `c1_1`.